The Claude Code Analytics API, part of Anthropic's Admin API, returns daily aggregated usage metrics for an organization's Claude Code users, and those metrics feed several kinds of reporting. Organizations use it to build executive dashboards that show how Claude Code affects development velocity, to follow individual and team productivity over time, and to watch spending patterns and allocate costs by team or project. It also shows which teams and users get the most value from Claude Code, and it supplies concrete numbers for justifying return on investment (ROI) and expanding adoption internally.